To keep subtitle cleanup consistent across episodes, a video-captioning service turned the randomness down in its Claude Haiku 4.5 requests. A shared helper function adds those knobs to every call the company makes, and now one service is moving to Claude Haiku 5.5.

The knobs are the sampling parameters `temperature`, `top_p`, and `top_k`. Migrating Messages API code to Claude Haiku 5.5 means removing all three from requests, whichever Haiku model the code starts from. Because the shared helper injects them, the developer has to change the helper, or bypass it, so that none reach the new model. A cleaned-up request contains none of the three fields:

```json
{
  "model": "claude-haiku-5-5",
  "max_tokens": 16000,
  "messages": [{ "role": "user", "content": "Clean up these subtitles: ..." }]
}
```